Microsoft Clarity Skills - Automations.app carries the Verified developer tier on its Claude marketplace listing. In the marketplace's terms, Verified plugins come from developers whose identity Anthropic has verified. The developer in this case is Automations.app, which made the plugin and its 14 Microsoft Clarity Agent Skills.